**Q: Newbie question: when I bundle many prompts into one Claude batch, can a later prompt see what an earlier one said, like a conversation?**

No. The Message Batches API groups Messages requests for asynchronous processing, but it handles each one independently, with no data leakage between requests. Being in the same batch doesn't make two prompts share content, so each request has to carry whatever it needs.

This separation is one of the API's privacy measures. Another is that results don't stay around indefinitely: they are available for 29 days after the batch is created and follow Anthropic's data retention policy. Download anything you want to keep within that period.